**Choosing which tools run on their own and which wait for approval (Claude Agent SDK)**

Some tools in an agent should run as soon as Claude calls them, while others should need approval first. In the Claude Agent SDK, that split is set by configuring permissions. Listing a tool among the allowed tools pre-approves it, as in the TypeScript `query()` call below, where `converterServer` is an in-process server from `createSdkMcpServer`. For the opposite case, the TypeScript SDK accepts a per-tool `permission_policy` on the config object returned by `createSdkMcpServer()`, which can demand approval for Claude's calls or block them.

```typescript
query({
  prompt: "Convert 100 kilometers to miles.",
  options: {
    mcpServers: { converter: converterServer },
    allowedTools: ["mcp__converter__convert_units"]
  }
})
```